**LiteLLM route `vertex_ai/claude-opus-4-7` for Claude for Microsoft 365**

`vertex_ai/claude-opus-4-7` is the `model` value that points a LiteLLM gateway at Google Cloud Vertex AI when it serves the Claude for Microsoft 365 add-ins. Two more keys accompany it under `litellm_params`: `vertex_project`, which holds the Google Cloud project ID (the placeholder is `your-gcp-project-id`), and `vertex_location`, set to `us-east5` in the example.

```yaml
model_list:
  - model_name: claude-opus-4-7
    litellm_params:
      model: vertex_ai/claude-opus-4-7
      vertex_project: your-gcp-project-id
      vertex_location: us-east5

litellm_settings:
  drop_params: true

general_settings:
  master_key: os.environ/LITELLM_MASTER_KEY
```

Anthropic does not endorse, maintain or audit LiteLLM, which is a third-party proxy.